**My users sign in with Enterprise accounts, so our admin-console settings for Claude Code must apply in Cowork too, right?**

No. In a Cowork session (Claude Desktop's mode for longer agentic work) running on the local machine, Claude Code never fetches admin-console settings, even when the user signs in with a Team or Enterprise account. It reads policy deployed to the machine instead, unless your Claude Desktop configuration sets `requireCoworkFullVmSandbox`. In remote Cowork sessions, Claude Code receives neither admin-console settings nor device-deployed policy.

Two browser keys work differently. The Desktop app reads `browserExternalPageTools` and `disableBrowserExternalNavigation` itself, separately from Claude Code, so they restrict the built-in browser in local, full VM sandbox, and remote Cowork sessions.